An organization that configures a customer-managed encryption key (CMEK) on GCP or Azure for a Claude API Workspace has no compartment value to add to the key's configuration, because Anthropic enforces the compartment binding on its own. The value that can be left out is `compartment_id`. It names the Workspace's encryption compartment and is included in the `BetaWorkspace` object returned by the beta Create Workspace endpoint, `POST /v1/organizations/workspaces`.